How a gateway credential is issued determines how Claude Code should obtain it for an organization's LLM gateway proxy. For an unchanging key that you enter one time, the credential environment variable is enough. Other credentials run out on a schedule or have to be retrieved by a vault or SSO command, and sometimes an administrator specifies a fetch command. In those situations Claude Code runs a command to get the value, and that command is called an `apiKeyHelper`.